**Q: Suppose I contradict myself during the litigation-legal setup, say "fight everything" early on and "settle quickly" later. Does it get caught before anything is saved?**

It's meant to be. The `/cold-start-interview` skill in Anthropic's claude-for-legal litigation-legal plugin tells Claude to re-read every captured answer in order before committing the plugin config, looking for three kinds of mistake. For contradictions like yours, Claude surfaces both answers and asks which governs. For drifted specifics, such as names, dates or thresholds that changed between parts of the interview, it confirms the final value. For skipped gaps, it names blank areas you might want to complete now rather than later via `--redo`, the flag that re-runs the full interview.